`anthropic.NewClient(option.WithAPIKey("your-api-key"))` builds an Anthropic Go SDK client with an explicitly supplied key, and it is meant only for cases where a specific key must be injected. It is not an invitation to hardcode a key in source. For local development with Claude Managed Agents, the form without arguments is preferred, since it reads credentials from the environment.

```go
// Only when a specific key has to be injected
client := anthropic.NewClient(
    option.WithAPIKey("your-api-key"),
)
```